Three colleagues share a lunch table at a research hospital: a microbiologist who spends her days culturing bacteria, a bioinformatician who writes analysis pipelines, and a physician who runs clinical studies. The microbiologist has never used an AI tool and assumes that any training on the subject is written for programmers like her bioinformatician friend.

All three fit the audience of AI Fluency for Scientists, a Claude Academy course in beta. It is meant for working scientists in the life sciences, and it covers bench, computational and clinical researchers alike. No AI experience is needed, so the microbiologist can begin without any preparation in the subject, and the group could take the same course despite their different kinds of work.